A browser build fails when a `node:` builtin ends up in a bundled chunk, and lazy loading doesn't prevent it, since bundlers follow any statically resolvable import, even `import('./relative/path')`. Anthropic's TypeScript SDK targets browsers as well as Node, Deno, Bun, and edge runtimes. Type-only imports of builtins (`import type`) are erased and allowed everywhere. Other references to Node builtins must sit in a module called `node.ts`, replaced by a shim through the `browser` field of package.json. The `CLAUDE.md` of anthropic-sdk-typescript states this rule, which eslint enforces.